A shell command in a **Manual** mode Claude tab session can be blocked without any prompt to the user, which is the outcome when the inference provider's review flags it. This applies to Claude Desktop 19.39161.1 or later on Claude Models on Google Cloud (Anthropic managed). When the review returns no verdict, the command normally goes ahead, but Claude may refuse if the content of the request, such as excessive length, kept the review from happening. Admins who want users consulted in the no-verdict case set `Bash` to `"ask"` in `builtinToolPolicy`.